**What manifest do I apply so that self-hosted Claude Managed Agents sandboxes can run under `runc` on my reserved nodes?**

You need a Kubernetes RuntimeClass, the object that chooses the runtime and the nodes for sandbox pods. Save this as `runc.yaml`:

```yaml
apiVersion: node.k8s.io/v1
kind: RuntimeClass
metadata:
  name: runc
handler: runc
scheduling:
  nodeSelector:
    cma.anthropic.com/sandbox-node: "true"
  tolerations:
    - key: cma.anthropic.com/sandbox-node
      operator: Equal
      value: "true"
      effect: NoSchedule
```

Then apply it:

```bash
kubectl apply -f runc.yaml
```

The handler is `runc`, the standard container runtime. The selector and toleration correspond to the label `cma.anthropic.com/sandbox-node=true` and the taint `cma.anthropic.com/sandbox-node=true:NoSchedule` that each sandbox node should already have.